**Q: I assumed the clinical-trial-protocol-skill has Claude read all of its reference files at the start so it knows the whole plan. Is that how it works?**

It works the other way. The clinical-trial-protocol-skill in the anthropics/life-sciences repository uses on-demand loading for its subskills, the markdown files that hold each step's instructions. Claude is told to open a subskill file only when that step is ready to execute, and then to carry out all the instructions inside it. The skill words the rule this way: "Do NOT read subskill files in advance. Only read them at the moment of execution." For example, `references/03-protocol-intervention.md` is read when Step 3 executes and not earlier. The skill's stated reason is that pre-reading all subskills wastes context and memory.